Anthropic's FutureHouse case study names three tangible consequences of the scientific literature bottleneck, meaning the fact that there is more published research than scientists have time to read and synthesize. Graduate students delay their research for months-long literature reviews. Drug development teams unknowingly duplicate approaches that have already failed. Cross-disciplinary breakthroughs remain undiscovered.